A field geologist calls her mining company's help desk from an airport: her laptop is gone, and it was logged in to Claude. Marek, the administrator on duty, needs to close that door quickly.

A missing laptop is one of two situations that Anthropic's Claude changelog gives for the Claude Enterprise sign-out endpoint in the Admin API; the other is an account that looks wrong. The call suits both because it ends the member's sign-in sessions and trusted devices on every browser and device, plus their OAuth tokens for the organization.

Marek sends the beta request with the `admin-user-sign-out-2026-10-08` header:

```
POST /v1/organizations/users/{user_id}/sign_out
```

The geologist stays in the organization and can sign in again right away. Marek then checks her API keys, running cloud sessions and scheduled routines separately, since the call doesn't end those.